**I went through every cause of `user_profile_not_billable` and none fully explains our failure. What am I missing?**

Check the causes of `user_profile_billing_not_authorized` too. These are both 403 codes in Claude Platform's linked billing (beta), and they overlap: when a request matches causes of both, the Claude API can return either one.

Suppose the request uses the wrong credential and the customer also isn't linked. You might see `user_profile_not_billable` or `user_profile_billing_not_authorized`, so the code you received may reflect only part of the problem. Handle the two codes together in your error logic, and whenever one code's causes leave a refusal unexplained, go through the other's.